**Why Claude isn't yet following an imported project's instructions**

A user who has imported another device's export file into Claude Desktop on third-party (3P) may find that Claude doesn't yet apply the instructions written for a project. Confirming ownership of the file is one step, and accepting the project instructions is another that must happen before Claude uses them. As for a project's content, each project gets a new folder on the new device, and the import puts copies of its project files there.